**I'm new to remote work in Claude Desktop. My SSH session shows that a hook of my plugin "gave no usable answer." The same plugin is fine locally. What's missing?**

Look at the command that the hook runs. The full message reads `A hook of the "<plugin>" plugin gave no usable answer`, with the plugin's name in place of `<plugin>`. The remedy is on the remote machine, not on your own computer: install there the programs that the hook's command calls. If the command pipes its input through `jq` or runs a script with `python3`, for example, install `jq` or `python3` on the machine that your SSH session connects to.